# Planning memo: adding Claude tools to four services

**Situation.** Our booking backend is Java, the storefront is PHP, the admin console is Ruby and the pricing engine is Rust. Each should let Claude call local functions. The candidate is the tool runner, a beta helper in Anthropic's SDKs that runs requested tools, handles the request/response cycle and tracks conversation state.

**Pricing engine (Rust).** The Rust SDK doesn't have a tool runner. This service uses the manual loop, meaning that our code handles tool calls, tool results and the conversation itself. The estimate should cover that extra work.

**Booking backend (Java).** No schema is written by hand. The SDK generates it from an annotated input class.

**Storefront (PHP).** The team authors JSON schema directly. Each tool is an `Anthropic\Lib\Tools\BetaRunnableTool` built from two named arguments: `definition`, an array of `name`, `description` and `input_schema` (which in turn has `type`, `properties` and `required`), and `run`, a closure in the style of `fn (array $input): string => ...`.

**Admin console (Ruby).** Each tool is a pair of classes, and the SDK converts the input class to JSON schema:

```ruby
class GetWeatherInput < Anthropic::BaseModel
  required :location, String, doc: "The city and state, e.g. San Francisco, CA"
  optional :unit, Anthropic::InputSchema::EnumOf["celsius", "fahrenheit"],
           doc: "Temperature unit"
end

class GetWeather < Anthropic::BaseTool
  doc "Get the current weather in a given location"
  input_schema GetWeatherInput

  def call(input)
    JSON.generate({temperature: "20°C", condition: "Sunny"})
  end
end
```

**Review consequence.** Reviewers read a schema array in PHP, annotations in Java and field declarations in Ruby.

**Exception.** A Java, PHP or Ruby workflow that needs human-in-the-loop approval, custom logging or conditional execution should also use the manual loop.